Where does the tunnel token sit when a Claude Platform MCP tunnel (research preview) runs on Docker Compose? The answer depends on the setup flow. The programmatic flow writes it to the file `data/tunnel-token`, while the manual flow leaves it in the operator's shell environment. Private keys and certificates are stored under `data/` in both flows. Since that one folder collects the secrets kept on disk, decommissioning finishes by wiping it with `sudo rm -rf data`. In the manual flow the token is not inside the folder, so the command does not touch it.